Mocking an unwired connector takes a realistic payload shape, whether for files in an outbox, for a custom tool's `input_schema`, or for both. Ready-made JSON schemas cover `broker.place_order`, `crm.create_note`, `calendar.create_event`, `webhook.post` for the founder's own backend, `issue.create` for Linear, Jira or GitHub Issues, `email.create_draft` / `email.send` and `slack.post_message`. They keep only the fields that matter, leaving extension to match the founder's real system. These templates are in the mock-connectors reference of launch-your-agent, Anthropic's Claude Code skill for Claude Managed Agents.